Protection for health data in the Claude API follows the conversation and not the tool definitions. What is sent as a prompt and what comes back as a response are under HIPAA safeguards, whereas a compiled tool schema sitting in the API's cache is not protected in the same way. Protected health information (PHI) should therefore appear only in message content whenever a request includes tools marked `strict: true`, the setting known as strict tool use.